A film studio's developer pastes a project ID into her contributor report and gets a 400 error. The ID begins with `chan_`, unlike the ones that worked before.

The project filter on user activity in the Claude Enterprise Analytics API takes IDs of classic projects (the kind that bundles chats) only. A `chan_` ID belongs to the new projects experience and is rejected.

For classic projects, the filtered report has two more rules. Each day's project activity for a user is counted in exactly one place. If the user sent a chat message that day in Chat and Cowork unified (Cowork's features inside claude.ai chat), all of it goes to `chat_cowork_unified_metrics.chat`; otherwise it goes to `chat_metrics`. Her report therefore has to read both locations. Also, `distinct_skills_used_count` in `chat_metrics` is `null` under this filter, meaning that the value is not available.